The Claude Opus 5.5 price change saves token-billed customers more on current Claude Code traffic than the identical change would have saved six months earlier, Anthropic said when it published its analysis. The reason it gave is that context per request had increased roughly 2.6x over those six months, so a larger share of each bill now consists of re-read context, the part whose price fell the most.